To say which resource should be updated in a Claude API Managed Agents session (beta), a caller puts two identifiers in the URL. The session's ID comes first and the resource's ID comes second, each as a string. In the Update Session Resource route, `POST /v1/sessions/{session_id}/resources/{resource_id}`, these path parameters are named `session_id` and `resource_id`.